**Archive Deployment on Claude Platform on AWS**

On Claude Platform on AWS, Archive Deployment archives a Claude Managed Agents (beta) deployment through the regional host `aws-external-anthropic.$AWS_REGION.api.aws`. The request is signed with SigV4 through curl's `--aws-sigv4` option, using the AWS access key and secret key. It also sends the session token in `x-amz-security-token` and the workspace in `anthropic-workspace-id`.

```bash
curl https://aws-external-anthropic.$AWS_REGION.api.aws/v1/deployments/$DEPLOYMENT_ID/archive \
    -X POST \
    -H 'anthropic-version: 2026-10-21' \
    -H 'anthropic-beta: managed-agents-2026-04-01' \
    --aws-sigv4 "aws:amz:$AWS_REGION:aws-external-anthropic" \
    --user "$AWS_ACCESS_KEY_ID:$AWS_SECRET_ACCESS_KEY" \
    -H "x-amz-security-token: $AWS_SESSION_TOKEN" \
    -H "anthropic-workspace-id: $ANTHROPIC_AWS_WORKSPACE_ID"
```